# Frequently asked questions: writing entries for `allowed_domains` and `blocked_domains`

These answers cover Claude Managed Agents, where the built-in `web_search` and `web_fetch` tools of `agent_toolset_20260401` each take a domain list on their `configs` entry: `allowed_domains` (the only hosts reachable) or `blocked_domains` (hosts never reachable), but not both on one entry.

**Can I paste a URL from my browser?** No. An entry is a plain hostname like `example.com`. A scheme (`https://example.com`), a port (`example.com:443`) and a wildcard (`*.example.com`) are all invalid.

**Without wildcards, how do I include subdomains?** They are included already. `example.com` matches itself and hosts under it, such as `docs.example.com`. Coverage runs only downward: `docs.example.com` reaches neither its parent `example.com` nor its sibling `api.example.com`.

**Do I need a separate `www.` entry?** Not if you list the bare domain. `www.` is a subdomain like any other, so `example.com` handles both forms, while `www.example.com` misses the bare one.

**Do capitals or a final slash matter?** Case makes no difference, and one trailing `/` is ignored.

**Can I limit a tool to one section of a site?** Only `web_search` accepts a path suffix, for example `example.com/blog`, and the suffix cannot contain spaces, `?`, `#`, `$`, `,`, `|`, `^` or `!`. The search provider treats the path as a URL pattern, so prefer plain hostnames. `web_fetch` entries never take a path.

**How long can a list be?** Between 1 and 64 domains, each 1 to 255 characters, with no domain repeated within the list.

**How do I say "no restriction"?** Leave the field out or send `null`. An empty list is rejected.